**QuickNode in the Claude Marketplace**

QuickNode is a plugin listed in the Claude marketplace under the tagline "Manage blockchain infrastructure right in Claude." It brings enterprise blockchain infrastructure management into Claude through a single connector, meaning one integration that supplies Claude with a set of named tools for working with QuickNode.

The marketplace listing describes four kinds of work that users can carry out from natural language. They can manage endpoints across 80+ chains and 135+ networks. They can monitor logs and usage. They can configure rate limits and security controls. They can also handle billing visibility. The figures for chains and networks are the listing's own.

The endpoint is the central object in this tool set, and most tool names contain the word. Four tools deal with endpoints as whole units:

- `list-endpoints`
- `get-endpoint`
- `create-endpoint`
- `delete-endpoint`

Their names follow a consistent pattern of a verb followed by the object it acts on, joined with hyphens. The plural form appears only in `list-endpoints`, while the get, create and delete tools each name a single endpoint. No tool is called simply update-endpoint; the tools whose names begin with "update-endpoint" are the ones for security options and rate limits.

A fifth tool, `list-chains`, accompanies the endpoint tools. It is the only tool in the QuickNode connector whose name refers to chains rather than to endpoints, security rules, RPC usage or billing.